A clinic administrator is asked to pull up the transfer notes from the summer term of 2026. She is looking at a directory listing and needs to know how the terms are labeled so that she opens the right one.

In the legal-clinic plugin (Claude for Law School Clinics), published in Anthropic's claude-for-legal GitHub repository, end-of-semester case handoff memos live in the `handoffs/` directory, with one folder per semester. The folder name follows the pattern `[year]-[spring|summer|fall]`: the year, a hyphen, and one of three term names. Examples:

```
2026-spring
2026-summer
2026-fall
```

The folder she wants is `2026-summer`, inside `handoffs/`. In it she finds `_summary.md`, the rollup across cases, and one memo for each case that was active at the end of that semester.